Suppose an organization switches off its Compliance API for a period, and an Anthropic reviewer views its covered content during that time. The organization cannot read the resulting event while the API stays off, but Anthropic still records it. After the Compliance API is re-enabled, the event can be retrieved from the Activity Feed. This separation of recording from reading applies to the events of Access Transparency, provided that feature is enabled for the content.